**Is the `description` field on MCP's `Implementation` only for servers? I'm on the client side and wondered whether to fill it in.**

Both sides can use it. In Model Context Protocol (MCP) version 2026-07-28, `Implementation` describes an MCP implementation, and its optional `description` string is a human-readable account of what that implementation does. Clients and servers alike can use it to give context about their purpose and capabilities. A server might describe the types of resources or tools it provides, while a client might describe its intended use case:

```json
{
  "name": "ExampleClient",
  "version": "1.0.0",
  "description": "A client for looking up weather forecasts."
}
```

Since `description` is optional, an `Implementation` with only `name` and `version` is still complete.